**Being ready when auditors ask about a policy**

Ingrid heads HR and will sit in on her company's audit walkthrough, the conversation in which auditors ask about policies. She hasn't read most of those policies since they were written, and she has no time to reread them all and take notes.

Claude Cowork in the Claude desktop app can read each policy in a folder and write a one-page reference cheat sheet for her to use when auditors ask questions. After giving Claude access to the folder, she asks:

```
Read our policies folder and create a one-page reference
doc. For each policy: what it covers, last updated date,
and the 2-3 key requirements I should be able to explain.
```

Ingrid gets an entry for each policy with those three items, and she keeps the page beside her during the walkthrough.